# How to make Code Review skip PR Steward's pushes

PR Steward, the Claude Code feature that pushes fixes to GitHub pull requests, can start a billed Code Review with every push by default. The **Skip reviews of Steward's own pushes** switch reduces the number of reviews that you pay for. Code Review and PR Steward must both be on.

**1. Protect merges first.** A required **Claude Code Review** check still passes when a review is skipped, so PR Steward's commits can merge unreviewed. In GitHub, set branch rules that require an approval after each push: dismiss stale approvals when new commits are pushed, or require approval of the most recent push.

**2. Check your Claude Approvals policy, if you use one.** Find out whether it allows merges without human review. If one of its conditions uses Code Review's result, Approvals can react to a skipped review in several ways. For example, it can count an earlier result, such as one kept by the policy's `reuse` key, and pass the **Claude Approvals** check on skipped commits. It can also start a billed review itself, or fail the check.

**3. Turn on the switch.** Open **Organization settings > Claude Ship**. The organization-wide switch sits under the **Steward** switch. For a single repository, click **Edit** beside it. What you choose for a repository overrides the organization's setting.

**4. Confirm the result.** After a skipped push, the check run's title reads **Code review skipped: PR Steward's own push**.

**5. Review skipped commits when you need to.** Post this comment on the pull request:

```text
@claude review
```

The comment gets the skipped commits reviewed, and it gives a Claude Approvals policy a new result.